**Updating beta plugin code after the 2026-12-14 PHP release**

Beta plugin code in PHP that refers to certain error and details types by a Beta-prefixed name, or finds them in the beta namespace, needed new references after version 1.21.0 of the Anthropic PHP SDK on 2026-12-14. The prefix was dropped and the types were moved out of that namespace for six errors: `scan_failed`, `scan_pending`, `registration_pending`, `plugin_name_taken`, `skill_name_taken` and `unsupported_charset`. One variant was also taken away from an installation setting's target, namely `organization_member`.